Festival-goers text an event-ticketing bot from the day tickets go on sale until the gates close, and the history it resends keeps growing. The bot runs on Claude Haiku 5.5. Some promoters host it on Microsoft Foundry and others on Google Cloud.

On-demand compaction lets the bot swap the old messages for a summary, for example once an order is complete. Claude Haiku 5.5 can use this beta through the Messages API on Microsoft Foundry (hosted on Azure), Microsoft Foundry (hosted on Anthropic), Claude Models on Google Cloud (Anthropic managed) and Claude Models on Google Cloud (Google managed), so no promoter needs another model.

The bot sends the conversation with the `compact-2026-09-04` beta header and this parameter:

```json
"compaction": {"type": "summarize"}
```

The response holds one `compaction` block and no reply. That block opens `messages` on later requests, which also need the header.